Claude Code supports custom Agent Skills, which are directories you create with a `SKILL.md` file of instructions for Claude. It does not offer Anthropic's pre-built document Skills: the PowerPoint, Excel, Word and PDF Skills are not available in Claude Code. Those four are available on claude.ai, the Claude API and some cloud platforms.